# How to complete the Launch Claude Tag step

Launching is the last setup step for Claude Tag, which puts Claude in your Slack channels. You need the Owner role in a Claude organization on a Team or Enterprise plan, and a Slack workspace that is already paired. Work on the setup page at `claude.ai/admin-settings/claude-tag`.

1. **Choose a monthly spend limit.** Pick `$500`, `$1,000`, `$2,500`, `$5,000`, **Unlimited**, or **Custom** for any US-dollar figure up to `$1,000,000`. You'll find `$2,500` already selected unless your organization has an existing Claude Tag limit. If your setup included the **Buy usage credits** step, no picker appears here; set the limit once you've launched, at `claude.ai/admin-settings/usage/claude-tag`.
2. **Select channels.** When the step lists public channels from the paired workspace, select one or more. The **Launch Claude Tag** button is unavailable until you do, and Claude joins your selections at launch so people can tag it there immediately. When no list appears, launch first and then run `/invite @Claude` in a Slack channel.
3. **Decide on the welcome DMs.** The **Let members know they can now tag Claude** toggle starts on. Left on, it has Claude send each workspace member a getting-started direct message after launch, and those messages don't count toward your usage. Switch it off to skip them. If you paired a whole Slack Enterprise Grid, the toggle is absent and launching sends no DMs.
4. **Click Launch Claude Tag.** Claude now answers mentions in the paired workspace. The page shows **You're set**, and **Done** opens the Claude Tag admin page.

If you leave the page before clicking launch, the pairing stays saved but the choices from steps 1 to 3 don't.